**Review of a proposed custom role for a Claude Enterprise research team**

The draft lists capabilities the role would grant:

> Role: Research team
> Grants: Chat, Web search, Projects (beta), Create skills, Claude Code, Claude Code dynamic workflows
> Rollout: create the role and assign it to the Research group

**Conversation features.** Chat covers web, desktop, and mobile apps, and Web search covers searching in conversations. The team also asked to run code and create files in conversations and to use memory across conversations. Those are two more capabilities, Code execution and file creation and Memory, and both are missing.

**Projects.** Projects (beta) is the new version of projects, where Claude coordinates work across threads. It isn't a sharing permission, and these beta projects can't be shared. Sharing projects with everyone in the organization is the Public projects capability.

**Skills.** Create skills permits creating or uploading custom skills. Sharing is split by audience: Share skills and plugins with org members for specific people, Share skills and plugins with groups for a group, and Share skills with the full organization for everyone at once. Pick the ones the team needs.

**Dynamic workflows.** Please confirm this is intended. It lets Claude run large engineering tasks end to end in a single session, including audits, migrations, and bug hunts across a codebase. Runs can take hours and use more tokens than typical sessions.

**Rollout.** The plan omits the last step of the usual workflow. After assigning the role to the group, set the members' roles to "Custom" so that their groups' custom roles govern access entirely.